"Can we keep these for ten years instead of seven?" asks the product lead of a home-repair booking app, looking at the review records in the team's AWS bucket.

With customer-owned storage on Amazon S3, a feature of Enterprise Frontier Safeguards (beta) that uses a bucket in your own cloud account, the setup file has exactly one value you can set yourself. CloudFormation calls it `ReviewExpiryDays`, and Terraform calls it `review_expiry_days`. It counts the days after which Safety Case files and your team's responses expire. The default is 2,555 days, about 7 years, and the ceiling is 9,999, so 3,650 is allowed.

Summaries follow a separate limit. A summary expires after 28 days whenever that comes sooner than the configured number, so a setting of 3,650 doesn't extend it. A changed number also applies to files already in the bucket.